The technical founder of a board-game rules assistant is registering her AWS account so that her Claude usage is billed through AWS Marketplace. On the sign-up page she ticks the agreement checkbox, clicks **Continue**, and gets a banner reading "Sign-up failed: Failed to enable OutboundWebIdentityFederation". Her first instinct is to start drafting a support request.

For Claude Platform on AWS, this banner on the first submit has a simple fix, which is to click **Continue** again. The name in the banner refers to outbound web identity federation, the AWS capability that the platform's gateway uses to mint a JWT and forward it to Anthropic. The IAM enablement can take a moment to take effect, so the first submit may report a failure. She stays on the same sign-up page in the AWS Console and submits a second time.